Letter case in a TRES Finance ledger link depends on the filter. Writing `Spam` for an activity or `crypto` for an asset class breaks the rule, because those enum IDs follow the schema as `SPAM` and `CRYPTO`. Platform names go the other way and are written in lowercase, as `ethereum`, not `ETHEREUM`. Display names are never substituted for enum IDs. These casing rules, including the lowercase treatment of the `platforms` parameter, are set by the tres-ledger-link skill in the TRES Finance plugin for Claude Code.